# Design note: the three states of `autoPort` in Claude Desktop

Preview servers in the Claude Desktop Code tab are defined in `.claude/launch.json`, where each entry can name a preferred `port`. The `autoPort` field determines the outcome when that port is already in use.

| Value | Outcome on a conflict | Intended for |
| - | - | - |
| `true` | Claude finds and uses a free port automatically | Most dev servers |
| `false` | Claude fails with an error | Servers that need a specific port, such as for OAuth callbacks or CORS allowlists |
| Not set (default) | The server gets the next free port, with one exception | Entries that state no preference |

The exception for the unset state requires three things at once. The start command is an `npm`, `yarn`, `pnpm` or `bun` script; the preferred port is hardcoded in that script, or the script is one Claude can't inspect; and the entry's `runtimeArgs` list doesn't pass the port. The server then stays stopped.

The unset state also depends on the app version. Before Claude Desktop v2.37337.0, Claude asked whether the server needed that exact port and saved the answer in `launch.json`, instead of moving to the next free port.

Because the field belongs to an entry, servers in one project can differ. In a monorepo with several entries in `configurations`, a `frontend` entry with `"cwd": "apps/web"`, `"port": 3000` and `"autoPort": true` picks a free port if 3000 is taken. An `api` entry beside it, with `"cwd": "server"`, `"port": 8080`, `"env": { "NODE_ENV": "development" }` and `"autoPort": false`, accepts only 8080.